**An input with the same verdict every round**

One input in a Claude app's eval has passed under every prompt tried, and another has failed under all of them. Rerunning either in the next improvement round costs tokens and teaches nothing. More useful inputs show up in the pilot (trial) run as those with high score variance across repetitions, distance from the median, or disagreement from the grading model. Ordering the cases on those measures and retaining the top K is called trimming to the discriminating cases.